**Q: Is there a dedicated alert for a Claude Managed Agents session running out of budget? And will it spam me while the session sits paused?**

There is one: subscribe your webhook endpoint to `session.budget_reached`. Anthropic sends it when a session reaches its budget and pauses. The event fires at most once for each budget value, so a session sitting at the same cap does not keep producing new events. If you change the budget and the session later reaches the new value, that value can produce its own event.

Delivery is a separate matter from firing. An endpoint can receive the same event more than once, and every attempt carries the same top-level `id`, which equals the `webhook-id` header. Dedupe on that `id` before you alert anyone.